Winding down a finished prototype, a contractor named Yusuf wrote a cleanup script that removes the agent's large collection of saved notes. The script announces "everything removed" as soon as it sees confirmation that the store was deleted.

The confirmation he needs is in the Claude Compliance API activity feed. Deleting an agent memory store is recorded as `platform_memory_store_deleted`, a `PlatformMemoryStoreDeleted` object with `memory_store_id` and an optional `workspace_id`.

```
GET /v1/compliance/activities?activity_types[]=platform_memory_store_deleted
```

His message overstates what the activity shows. For very large stores, memory content removal may complete asynchronously, so it can still be in progress after the store's deletion is recorded. Yusuf changes the wording to "store deleted" and prints the `memory_store_id` beside it, making no claim that all memory content is already gone.